"Add something upbeat to my running mix," a listener types into a music app. The Java backend streams Claude's response, finds the tool call in the finished message and invokes its add-to-playlist function in a hand-written loop. Occasionally that function receives no track and no playlist name.

This comes from how the Anthropic Java SDK handles damaged tool input during streaming. In the message that `MessageAccumulator` builds from the stream's events, a tool call's input comes back as the empty object `{}` in two cases: the input was cut off, or it wasn't valid JSON.

Since the backend runs tools itself, it should make two checks before each call. First it looks at `stopReason()` on the final message. Then it inspects the input and confirms that the track and playlist are actually there. If the input is only `{}`, the add-to-playlist function should not be run.